# Worked example: an MCP SEP whose vote overlaps soft freeze

An author wants a SEP, a proposal reviewed by the Core Maintainers of the Model Context Protocol (MCP), included in the September specification release. Soft freeze, the point where release scope is fixed, comes 2.5 months before that release.

**The review.** The agenda is published on day 0 and the meeting takes place on day 14. There the author presents the proposal, its open questions, and implementation feedback, a job the working group lead or sponsoring Core Maintainer could also have done. The sponsor opens the acceptance vote after the presentation, and its 7 calendar days bring the formal review to its full three weeks on day 21.

**The problem.** Soft freeze falls on day 18, while the vote is still open.

**The result.** The SEP is not in the September release. Inclusion requires two things by the soft freeze date: Final status and a merged pull request. Final status comes only after the sponsor has verified every required artifact, including the specification changes, the reference implementation, and any required conformance tests. A freeze catches everything unmerged when it begins, so an open vote earns no exemption, and neither would an acceptance on day 17 without a merge.

**What follows.** The release date stays put, and the SEP is considered for a later release. A proposal still awaiting a decision keeps its status and goes back to the SEP review queue. An accepted SEP stays accepted unless a substantial redesign calls for another review. A later slot depends on the proposal's readiness and that cycle's scope, and until the September release is published, the changes stay in a proposal branch or pull request.